**Voice input for Claude when Office runs in a browser**

A user who works in the web version of Excel, PowerPoint, Word, or Outlook and wants to talk instead of type can turn to either the operating system's built-in dictation or the Office application's dictation feature. These two options stand in for the dictation feature of Claude for M365, which needs a desktop Office application. Claude's own dictation is missing on the web since an add-in hosted in the browser has no access to the microphone.